**Paused or gone for good? Interpreting a quiet thread**

A thread in a Claude Managed Agents (beta) session that stops working may be waiting or may be finished permanently, and the events keep the two apart. If the agent is waiting for input, the reason is given in `stop_reason` on a `session.thread_status_idle` event. If the thread can take no more input, for instance after an archive, an unrecoverable error or a completed advisor consultation, the event is `session.thread_status_terminated`. The start of activity on a thread is reported as `session.thread_status_running`.